**Enterprise Admin Console provider settings and Claude Code network access**

The Enterprise Admin Console is one place where an organization can set the cloud provider or gateway that Claude Code uses. Choosing this route adds a network requirement: developers who sign in to the organization need to reach certain Anthropic hosts as well. A firewall or proxy allowlist containing only the provider's or gateway's addresses is therefore incomplete for those developers.